**Q: We've shipped agents before, so I'm wary of starter kits. Has a team with its own agent experience tried Anthropic's commerce blueprint, and did it hold up?**

Zomato did, and it reported a clean run. Its engineers had the blueprint, Anthropic's repository of reference shopping and merchant agents for Claude, running with no blockers, and Zomato said "the setup worked exactly as documented." Zomato also compared it with its own experience: the practices the blueprint bakes in, from tool iteration limits to prompt caching, are the ones its team recognized from building Zomato's own agent. Its prediction concerns newcomers in particular. Zomato said that teams standing up their first agent on Claude will skip weeks of trial and error.